**House rules that live in a few people's heads**

Olu leads marketing at a regional bank. His team has its own colors, tone and review steps, and the finance group has its own way of building forecasts. New hires paste fragments of these rules into Claude, each slightly differently.

Custom Skills fit this need. Claude Skills are packages of instructions, executable code and resources, and they come in two types. Anthropic-managed Skills, such as `xlsx` and `pptx`, are pre-built and maintained by Anthropic. Custom Skills are user-defined Skills for specific workflows, such as brand guidelines or financial models.

Olu's team can package organizational knowledge, meaning company workflows and best practices, as a Custom Skill: a directory with a `SKILL.md` file and supporting files. The finance group can do the same for its models. As with all Skills, the code execution tool must be enabled.